**Q: No evals, no criteria yet. Which Anthropic page helps?**

Read "Define success criteria and build evaluations." That is the page in Anthropic's Claude Platform documentation with tips and guidance for the groundwork that comes before prompt engineering.

The groundwork has three parts: a clear definition of success criteria for your use case, some ways to empirically test against those criteria (the evals you mention), and a first draft prompt to improve. Anthropic's prompt engineering guide assumes all three are in place, and developers who don't have them are advised to spend time establishing them first. Once they exist, move on to "Prompting best practices," the living reference for the prompting techniques themselves.